**Q: If I turn off self-made plugins in Claude for Government, that uninstalls the ones people already uploaded, correct?**

It does not. Plugins that members uploaded or created earlier stay installed when **Let members add their own plugins** is off. The switch controls whether members can upload plugin files or have Claude create a plugin for them. It is off by default, lives under **Integrations** on the admin portal's **Config** page, and applies to Claude Desktop 1.37937.0 or later and to Claude Code. While off, it also narrows the **Plugin sources** setting in Claude Code: even under **Any source**, members cannot add their own marketplace from a file or folder on their machine.